Rotation can be passed with a share frame in the Zoom Video SDK for Windows only when the frame is sent as separate Y, U and V buffers. The single-buffer overload of `sendShareFrame` takes just the buffer, width, height and frameLength. Both overloads belong to `IZoomVideoSDKShareSender`, a pointer to which arrives in `onShareSendStarted`, and the counterpart callback is `onShareSendStopped()`. These two callbacks form `IZoomVideoSDKShareSource`, the virtual share source interface covered in the partner-built Zoom plugin in anthropics/knowledge-work-plugins.

```cpp
// pSender comes from onShareSendStarted(IZoomVideoSDKShareSender* pSender)
pSender->sendShareFrame(frameBuffer, width, height, frameLength);
pSender->sendShareFrame(yBuffer, uBuffer, vBuffer, width, height, frameLength, rotation);
```